**A few contractors can read Secrets in the Kubernetes namespace where our Claude Enterprise MCP tunnel runs. What does that let them see?**

It lets them read the key of the tunnel's certificate authority (CA), if that key is in the deployment. Two of the three certificate options put it there.

With **Setup token**, the stack's setup component stores its CA and the server certificate in the `mcp-tunnel` Secret. With **Your own CA**, you load `ca.crt` and `ca.key` into the `tunnel-ca` Secret yourself. Supplying the CA doesn't reduce the exposure: in both cases, anyone who can read the namespace's Secrets can read the CA key.

If the CA key must stay out of the deployment, use **Your own server certificate**. You then create a dedicated CA, and you issue and renew the proxy's certificate yourself.